**`docker-compose.yaml` security and runtime settings for MCP tunnels**

`docker-compose.yaml` in the reference deployment of MCP tunnels on Claude Platform (research preview) pins the `cloudflared` and `mcp-proxy` images by SHA-256 digest and gives both services the settings below. Four of them harden the container: a non-root user, a read-only filesystem, no privilege escalation and no Linux capabilities. The rest cover restarts, shutdown time and log rotation. Adapting the file to your organization's security requirements is your responsibility.

```yaml
restart: unless-stopped
user: "65532:65532"
read_only: true
security_opt:
  - no-new-privileges:true
cap_drop:
  - ALL
stop_grace_period: 30s
logging:
  options:
    max-size: "10m"
    max-file: "3"
```